**Q: We run Claude in Slack and I want to script channel setup, including what repos Claude gets. Which Enterprise Admin API key scope handles that?**

Use `write:claude_tag`, a scope of the Claude Tag API. Claude Tag is Claude working as a Slack teammate, and a Bundle is a named set of access, like connectors and repositories, that it can use in a channel or workspace.

With `write:claude_tag`, a key can set up and remove channels, change settings, and attach or detach Bundles. It can also edit a Bundle's instructions, repositories, plugins, credentials and domains. To view Claude Tag's Slack settings and Bundles, add `read:claude_tag`, because the write scope leaves out the read endpoints.